**`hookSpecificOutput` on `Elicitation` and `ElicitationResult` in Claude Code**

`Elicitation` and `ElicitationResult` are Claude Code hook events that occur within MCP tool execution, and they tie the `hookSpecificOutput` JSON field to the exit code. Claude Code applies `hookSpecificOutput` when the hook exits 0. On any other exit code, whether 1, 2 or something else, it ignores that field. This differs from an event such as `PreToolUse`, where valid JSON printed with exit 1 can still decide the outcome.